A bicycle-repair booking app's developer has hashing code for Anthropic access records but only self-generated expected values, so a bug would pass its own tests. Known test vectors exist for the Access Transparency transparency log (beta) on Claude Platform. A leaf entry is a version byte plus canonical JSON, and its hash is `SHA-256(0x00 || entry)`. The 11-key JSON below has one hash under `0x01` and another under `0x02`. Adding `user_profile_id`, which sorts between `type` and `workspace_id`, yields a 12-key `0x02` entry with a third hash. This Python test pins all three base64 values:

```python
import base64, hashlib

def h(version, text):
    entry = bytes([version]) + text.encode("utf-8")
    return base64.b64encode(hashlib.sha256(b"\x00" + entry).digest()).decode()

base = '{"accessed_at":"2025-07-08T18:39:58Z","accessor_department":"Trust & Safety","actor":{"email_address":null,"type":"anthropic_actor"},"created_at":"2025-07-08T18:40:00Z","id":"activity_01GPXmAhizavrUuoXNn3tzeA","organization_id":"org_015gtSHLz269eTwgrH8NX5yk","organization_uuid":"25f6429a-3293-49bf-afed-cb312911554b","reason_code":"safety_review","resource_details":{"id":"msg_01HXAMPLE12345678","parent":null,"type":"message"},"type":"anthropic_access","workspace_id":"wrkspc_01PaGUP2rbg1XDh7Z9W1CEpd"}'
with_profile = base.replace(
    '"workspace_id"',
    '"user_profile_id":"uprof_01H7Z9W1CEpdPaGUP2rbg1XD","workspace_id"',
)

assert h(0x01, base) == "6ro7vTcFq+sYDZiiGvZaFetUIoMSLig3DGDrCKK1HFU="
assert h(0x02, base) == "1iKC1LbEakcNTfp8OwW4LtItQu4+/K/pzaDDLVIA5XE="
assert h(0x02, with_profile) == "onAlpkDfdXmHPvbffiTpHAgBacf/mJCzTfNDibDrYp4="
```